**Transcript excerpt with commentary: a headless `/claude-api build-eval` run**

In this illustration, a developer is building an eval for a Claude-based product-description generator with the `claude-api` skill's `/claude-api build-eval` command. The run is headless, and `AskUserQuestion`, the multiple-choice tool that the interview normally uses, isn't available.

> **Assistant:** Your tooling is all command-line programs, so I'd make the runner a CLI. OK?
>
> **Developer:** Yes.

*Commentary.* Without the tool, decisions are gathered through one short question at a time, not in multiple-choice batches. The runner, which is the part that runs the app against each input, follows the codebase. A plain Python script is the usual form, but a CLI, a pytest suite or whatever suits the stack will do, and no framework is imposed.

> **Assistant:** We've revised the inputs four times. Final version: listings from the furniture and lighting categories, including the ones with missing dimensions, and no discontinued items. Do you approve this set?
>
> **Developer:** Yes, that's the set.

*Commentary.* The inputs are one of two sign-offs, the grading method being the other. After several rounds of refinement it is easy for both sides to lose track of what was actually agreed, so the final version is put in one message and confirmed once more before anything is built on it.

> **Assistant:** The run is finished, and listings with missing dimensions scored lowest. Details are in `report.html`.

*Commentary.* The result is a one-line headline plus the `report.html` path, which the workflow prefers to a chat listing of cases, prompts or per-case scores.